**Our approval workflow already decides which tools each team gets. Can it set up Claude Tag for a team's Slack channel on its own, without someone clicking through claude.ai?**

Yes, through the Claude Tag API, which is in beta for organizations on a Claude Enterprise plan. The API lets your own systems create a Claude Tag bundle, fill it with what Claude needs, such as credentials and allowed or blocked domains, and attach it to a Slack channel. An approval workflow that gives a team's channel its tools is one fit for it. A secrets manager that rotates a credential stored in a bundle is another. Your workflow authenticates with an API key that only the organization's primary owner can create.